**Q: Do I have to create every worker agent up front before a dynamic workflow can use it?**

You don't. A workflow run in Claude Managed Agents (beta) can use inline agents, which the workflow defines itself, predefined agents that you list in `workflows.predefined_agents`, or a mix. With nothing listed, the workflow defines all of its agents.

The model is a reason to create some ahead of time. Inline agents use the model of the agent the session runs. For a different model on part of the work, create that agent and list it, as in this Python example:

```python
multiagent={
    "type": "multiagent_20261001",
    "workflows": {
        "type": "enabled",
        "predefined_agents": [{"type": "agent", "id": research_agent.id}],
    },
}
```

Here `research_agent` is an agent you created earlier, for example with `model="claude-haiku-5-5"`. Amazon Bedrock doesn't offer the `multiagent_20261001` type.